**Code review: a Python cleanup script for a retired agent**

A pull request adds a short Python SDK script that retires an agent in Claude Managed Agents. An agent is a reusable, versioned configuration that bundles a model, system prompt, tools, MCP servers and skills. Here `client` is the SDK client and `agent` is the agent being retired.

```python
# Stable API, since this agent runs on claude-opus-5-6.
# Archiving also wipes old session transcripts.
archived = client.beta.agents.archive(agent.id)

print(f"Archived at: {archived.archived_at.isoformat()}")
```

**Comment 1, on "Stable API".** The call is correct, but this line of commentary is wrong. Agent configurations are in beta on every model, so picking `claude-opus-5-6`, or any other supported model, doesn't move the feature out of beta. Please reword it.

**Comment 2, on a missing note.** Record the beta header that the feature requires: `managed-agents-2026-04-01`. For readers who haven't met the mechanism, one sentence is enough. A beta header is how Claude Platform lets a developer reach experimental features and new model capabilities ahead of their inclusion in the standard API.

**Comment 3, on "wipes old session transcripts".** Archiving acts on the agent. It makes the agent read-only, it can't be undone, and it stops new sessions from referencing the agent, while existing sessions keep running. Sessions are stateful resources, and a session's transcript stays until you delete it. If this cleanup is meant to remove transcripts too, that deletion is a separate piece of work.

**Suggested version:**

```python
# Beta on every model; required beta header: managed-agents-2026-04-01
# Irreversible. Session transcripts persist until deleted.
archived = client.beta.agents.archive(agent.id)

print(f"Archived at: {archived.archived_at.isoformat()}")
```